A Shopify merchant who wants to manage sales reps, teams, customer ownership and commissions from Claude can find a plugin for that work in the Claude marketplace. The management takes place in Velocity, a Shopify app that the marketplace listing describes as serving B2B brands with sales reps. The plugin is named Velocity for Shopify.